One short line is all that claude.ai gives the administrator of a landscape design studio after she clicks **Add** for the studio's Azure key:

```text
The encryption key couldn’t be added.
```

The message means Anthropic's check on the customer-managed encryption key (CMEK) failed. **Add** on claude.ai runs the same check as **Verify** in the Claude Console, so the cause is among the verification failure causes for the key's service: AWS KMS, Google Cloud KMS, or Azure Key Vault.

Her key is in Azure Key Vault, which gives her four suspects. The key's current version may lack the right organization tag. The key type may be unsupported, or an AES key may be shorter than 256 bits. A new role assignment may need a few more minutes. The vault's network rules may block Anthropic.